**Lookup order of `fromEnv()` in the Anthropic Java SDK v3**

On a builder with no credential set, `fromEnv()` authenticates to the Claude API (version `2026-10-21`) with the first of these that it finds:

1. `ANTHROPIC_API_KEY`
2. `ANTHROPIC_AUTH_TOKEN`
3. `ANTHROPIC_PROFILE`
4. the workload identity federation variables
5. the active profile on disk

The system properties `anthropic.apiKey` and `anthropic.authToken` count as the environment. When both a key and a token are present there, a warning goes to `System.err` once.